**In the Claude API's spend limit increase requests, the approver is described with the same kinds of actor as the submitter, correct?**

Correct. In the beta Spend Limit Increase Requests resource, `BetaSpendLimitIncreaseRequestResolvedBy` identifies who approved or denied an increase request, and it has two alternatives:

```
BetaSpendLimitIncreaseRequestResolvedBy = BetaSpendLimitUserActor or BetaSpendLimitScopedAPIKeyActor
```

Those are the same two alternatives as in `BetaSpendLimitIncreaseRequestActor`, the type for who submitted the request. The two types differ in meaning: one names the submitter, while `BetaSpendLimitIncreaseRequestResolvedBy` names whoever approved or denied it, as either a user actor or a scoped API key actor.